Two changes cut the time that a Claude API task spends generating its responses: have the model produce fewer tokens, or have those tokens arrive faster. A developer tallying the tokens has to include the model's thinking, even when none of it is shown to the user. The quantity being reduced is the generation term of the approximate task-time equation, written as output tokens ÷ output speed. It sits alongside calls × time to first token and the time spent outside the model.